**Q: Claude API beta errors: one error type or several?**

Several, grouped under one name. The Claude API's Beta reference defines `BetaErrorObject` as a union type, meaning that a value of that type is one of a set of variant types. Three of the variants are `BetaInvalidRequestErrorObject`, `BetaAuthenticationErrorObject` and `BetaBillingErrorObject`, and there are 6 more:

```
BetaErrorObject = BetaInvalidRequestErrorObject or BetaAuthenticationErrorObject or BetaBillingErrorObject or 6 more
```

Code that handles a `BetaErrorObject` should therefore expect more than those three variants. `BetaErrorResponse` is a separate type in the same reference, and it is defined as an object rather than a union.